**Getting setup to run when you supply the CA**

Operators who bring their own certificate authority (CA) to a Claude Enterprise MCP tunnel switch setup on explicitly for a rerun. Under Argo CD, a full sync follows this change, and the value is set to `true` again later (a step only for your own CA):

```yaml
setup.skip: false
```

Under Helm, outside a failed first install or failed upgrade, the release isn't uninstalled. Apply the change with one flag placed after `-f values.yaml`, namely `--set setup.force=true`. For research preview tunnels, release 3.0.0 or later is required.